`output_format`, the deprecated structured outputs parameter, behaves in two ways in the Claude Python SDK. Given a schema dictionary in v1.0 and later, the SDK raises a `TypeError`. Given a Pydantic model in a call to `parse()` or `stream()`, it works unchanged and needs no beta header, because the SDK sends it as `output_config`. Code moving from Claude Opus 4.5 or 4.1 to Claude Opus 5.6 should move dictionary schemas to `output_config.format`.